**Our stack is on AWS. Can we operate self-hosted Managed Agents workers there?**

*And would our usual API keys carry over?*

Yes to the first part. Operating self-hosted workers for Claude Managed Agents is available in beta on Claude Platform on AWS. The other two platforms, also in beta, are the Claude API and Claude Models on Google Cloud (Anthropic managed). The Google Cloud option has one extra condition: you write your own worker, which calls the Environments Work endpoints.

Don't plan on reusing the keys. Setups on the Claude API use an organization API key and an environment key, but on a cloud platform other credentials replace both of them. Check worker authentication for your cloud platform before porting any script that expects those two keys.